Four Claude plans, namely Free, Pro, Max, and Ultra, are named by Anthropic without any qualifier as supporting link sharing for docs. Team and Enterprise plans appear in the same Dec 14, 2026 changelog entry, but only the eligible ones among them. The capability in question is sharing Claude Docs with the "Anyone with the link" setting.